**Q: Process-optimization skill, Anthropic Operations plugin: what method does it follow?**

It follows a four-step analysis framework, numbered in this order:

1. **Map Current State** documents how the process runs today, including steps, owners and timing.
2. **Identify Waste** looks for waiting, rework, handoffs, over-processing and manual work.
3. **Design Future State** reshapes the process, for example by eliminating unnecessary steps and automating where possible.
4. **Measure Impact** covers time saved per cycle, error rate reduction, cost savings and employee satisfaction improvement.

The first two steps examine the existing process, and the last two concern the improved version and its effect.